An organization that processes protected health information (PHI) on Claude Platform doesn't gain EFS by accepting the terms, because acceptance opens access only for organizations without PHI processing. Signing a Business Associate Agreement with Anthropic makes no difference to that outcome. Having HIPAA readiness enabled is also disqualifying for an organization. All of these are eligibility limits of Anthropic's beta program Enterprise Frontier Safeguards, abbreviated EFS.